**Custom connector comparison for an MCP App that stays invisible**

A custom connector gives a second connection for testing when an MCP App (an app shown with a Model Context Protocol tool call) stays invisible in Claude with no cause found. The method applies if the server runs locally, such as through `claude_desktop_config.json`, and can also serve Streamable HTTP. Expose the server through a tunnel, add it by URL, turn it on in a chat, and compare the same tool call on both connections. On Team and Enterprise plans, an Owner adds the connector for the organization. Without sign-in on the server, anyone reaching the tunnel's URL can call its tools, so shut the tunnel down as soon as you finish.